Because Claude leans heavily on its thinking content to produce a response, altered reasoning text is a risk to safe and consistent behavior. With extended thinking enabled, that reasoning travels in thinking blocks that an application on Google Cloud's Vertex AI includes in later conversation turns, where it could be changed. Guarding against this kind of modification is why each thinking block carries a cryptographic signature.